During a tool loop on the Claude Messages API, an application may want to add an operator instruction just after Claude emits a `tool_use` block. Inserting it before the corresponding `tool_result` gets a 400 error, so the instruction goes after the user turn that holds the result. What follows the instruction matters too: the next entry has to be an `assistant` turn, or there must be no next entry at all. Both constraints apply to mid-conversation system messages with content, meaning `role: "system"` entries in `messages` on supporting Claude models.